Commuters standing on a platform won't wait long for an answer about ticket zones. A city transit authority's help chat feels sluggish at rush hour, and its developer has been trimming prompts without much effect.

The `effort` parameter is the more direct control. Set as `output_config.effort` in the Messages API, it decides how many tokens Claude spends, and lower levels give faster, cheaper responses at some cost in capability. For chat and other latency-sensitive work on Claude Sonnet 5.5, start at `medium` or `low`. If the chat runs on Claude Sonnet 5 or Claude Sonnet 4.6, `low` is the level suited to high-volume or latency-sensitive chat and non-coding use cases.

With the Python SDK:

```python
client = anthropic.Anthropic()

response = client.messages.create(
    model="claude-sonnet-5-5",
    max_tokens=4096,
    messages=[{"role": "user", "content": "Which zone is the airport in?"}],
    output_config={"effort": "low"},
)
```